The engineering lead at a logistics firm has to sign off on a connector that lets a language model work with the firm's shipment tracker. It compiles and its tools respond, but he is unsure what standard should decide whether it is actually good.

Anthropic's mcp-builder skill, a guide in the anthropics/skills GitHub repository for building MCP (Model Context Protocol) servers, states a standard in its overview: "The quality of an MCP server is measured by how well it enables LLMs to accomplish real-world tasks." An MCP server lets LLMs interact with external services through tools.

Applied to his connector, the measure is whether a model using its tools can complete the firm's real tasks, such as finding a delayed shipment, since task completion by the LLM is what the skill counts as quality.